**What did Prosper Global's pilot survey of Claude users actually measure, and how many people were in it?**

Prosper Global, a global humanitarian organization, ran a midline survey during its Claude pilot that covered 42 users across 13 teams. Claude's customer story on the organization reports three results from it. Of those surveyed, 98% reported faster workflows. The average time reduction across tracked tasks was 88%. More than 540 hours were saved across 29 tracked tasks in a single month. The 88% figure and the hours saved apply to the tasks that were tracked in the pilot, while the 98% figure is the share of surveyed users who said their workflows had become faster.